**A pairing session: "Why does the summary appear twice?"**

Mira and Dev were debugging a report writer built on `claude-fable-5-2` and the Claude API's Resumable Messages beta (header `resumption-2026-10-08`).

**Dev:** The user sees the executive summary, then the same summary begins again in different words.

**Mira:** Look between the two copies. There's a `fallback` block, the marker for the point where Claude refused and another model took over the turn.

**Dev:** Why didn't the second model pick up after the summary?

**Mira:** It couldn't see it. Text from the refused output is visible to the new model only if a tool result comes after it. The opening paragraph preceded a tool call and its result, so the new model saw that paragraph. The summary came after the last tool result, so the model started it again below the `fallback` block.

**Dev:** So I delete the first summary.

**Mira:** From the screen, yes. In `messages` it has to stay. What the reader sees and what you send are different after a fallback: the renderer drops the earlier copy, and the conversation history keeps it.

**Dev:** And the opening paragraph stays on screen?

**Mira:** Yes. Only the text that was started again has a duplicate to hide.

**Dev:** This case came from server-side fallback. We also retry refusals ourselves when we get this value in `stop_details.resumption`:

```json
{ "type": "available_on_other_model", "token": "Er0BCkYIBxgC..." }
```

Does that path need separate handling?

**Mira:** The `fallback` block rules cover both. If your token retry ends `messages` with all the turn's complete blocks, the other model takes over and its response opens with a `fallback` block. Add that `content` to the same `assistant` message and run the same display logic. A retry that sends none of those blocks starts the turn again instead, and you discard them.